A founder named Tomás is preparing to release a scheduling app for dental clinics. He needs to study rival products, set a price, plan the release and have someone argue hard against his plan. He wants to know whether a single Claude plugin addresses all of that.

The Leeward Product Management Toolkit, a plugin in the Claude marketplace, names each of those tasks in its listing. According to the listing, the plugin's skills, commands and agents cover ten areas: market research, competitive analysis, strategy, pricing, launch planning, PRDs (product requirements documents), sprint planning, OKRs (objectives and key results), stakeholder updates and adversarial review.

Tomás can match his needs to that list directly. Studying rivals falls under competitive analysis, setting a price under pricing, planning the release under launch planning, and having his plan challenged under adversarial review.